Anyone with access to an Asana task can read an agent's work, leave comments, and steer it toward a desired result, because the agent posts its activity on the task, research plan and steps taken included. It is also visible to everyone that an agent is the one handling the task. This visibility applies whenever a task is assigned to one of Asana's AI agents, which the company calls AI teammates.